At a logistics company, Omar runs a Model Context Protocol (MCP) server with callable actions such as looking up a shipment or booking a courier. New actions appear whenever a carrier plugin is loaded, and his workaround is asking everyone to restart their client.

Callable actions are tools, and a server announces them with the `tools` field of `ServerCapabilities`, the object in the MCP 2026-07-28 schema that describes what a server supports. The field is present if the server offers any tools to call. An empty object declares baseline support:

```json
{
  "tools": {}
}
```

Omar's set of tools changes while the server runs, so the optional boolean `listChanged` is what he is after. Set to `true`, it declares that the server supports notifications for changes to the tool list:

```json
{
  "tools": {
    "listChanged": true
  }
}
```